**Our network forces everything through a corporate HTTP proxy. Does Claude Code bypass it when talking to our self-hosted Claude apps gateway? Anything to watch for at login?**

It doesn't bypass the proxy by default. Claude Code sends its requests through whatever proxy is set in `HTTPS_PROXY`, and requests bound for a gateway are included. There is a sign-in condition when that proxy applies to a Claude apps gateway that you host (Anthropic's self-hosted gateway between Claude Code and a model provider). Sign-in needs one of two things: either the proxy's hostname resolves to private addresses, or the gateway's host is listed in `NO_PROXY`. Check that one of these holds before developers run `/login`.